# Code Review: Moving an Order-Extraction Service to Claude Opus 5.6

The service uses structured outputs (responses constrained to a JSON schema) and the MCP connector on the Claude API. The pull request changes the model from Claude Opus 5.5 to `claude-opus-5-6` and nothing else. Four comments follow.

**1. The schema contains a nonstandard keyword.**

```json
{ "type": "string", "nullable": true }
```

`nullable` isn't part of JSON Schema. Claude Opus 5.6 answers most such keywords with a 400 error, under both structured outputs and strict tool use. That holds even where Claude Opus 5.5 tolerates them. Please remove or replace it, and search the other schemas too.

**2. The handler parses the output without reading the stop reason.** In rare cases the response won't match the schema, and Claude Opus 5.6 can report this:

```json
{ "stop_reason": "schema_enforcement_failed" }
```

Claude Opus 5.5 never returns that value, so no branch exists for it. Add one ahead of the JSON parsing, and do the same before executing any strict tool call. On Amazon Bedrock the same situation arrives as an error.

**3. The MCP server is named `localhost:8080`.** The colon makes Claude Opus 5.6 return a 400 error, although Claude Opus 5.5 accepts the name. Something like `orders-local` works, since short names of ASCII letters, digits, hyphens and underscores need no change. Other names should be tested and renamed if rejected.

**4. Rollout can affect open conversations.** When a thinking block (the model's earlier reasoning) is sent back, the API checks that the system prompt, tools and messages before it are unchanged. Apply any fix that alters tools or the system prompt to new conversations only. The history builder also strips empty thinking blocks, which can fail this check, as can a change in the MCP server's tool list.